**Q: PI has a Web API, but I'd guess the plant firewall usually makes it unreachable from outside. Is that how Claude for Manufacturing sees it?**

Yes. The known-systems reference in the plugin's `custom-connector` skill rates AVEVA/OSIsoft PI "3 in theory, 7 in practice" on its access ladder of connection tiers. The PI Web API exists, but the historian is usually firewalled with no external route. The reference groups PI with Ignition, Wonderware and Kepware as historian/SCADA systems and says this category is usually on-prem and firewalled. Ignition gets a rating of Tier 3 or 4, since it can be reached through its web API or by direct SQL against its database.